An executive assistant at an architecture practice is tired of copying emails and documents into an AI chat window. She asks the IT admin whether the assistant could reach her inbox and files itself.

Their firm runs Claude Desktop through Microsoft Foundry, and Anthropic's June 22, 2026 announcement covers this for AWS, Google Cloud, and Microsoft Foundry customers. A Microsoft 365 connector gives Claude access to mail and documents. The access goes through the customer's own Entra app, meaning an app belonging to the firm in Microsoft Entra.

The connector comes with tenant allowlisting, a list of the Microsoft 365 tenants that are permitted. It also supports GCC High/DoD endpoints, and that support was in beta at the time of the announcement. The admin can test the connector before rolling it out.